Staged errors are part of the Claude API restrictions on cloud sandboxes with `limited` networking in Claude Managed Agents (beta). Some of the errors for restricted calls reach sandboxes in stages. As a result, a Claude API call that works from your sandbox now might still be one that needs to move out of it, and a successful response does not show that the call is exempt.